`iss`, `sub`, `aud`, `iat` and `exp` must all appear in a client assertion, the identity provider's JWT that authenticates a Claude Platform OAuth (beta) app. `iss` repeats the provider's issuer URL exactly as registered through Workload Identity Federation. `sub` names your back end and has to fit the app's subject pattern when one is set. `aud` holds the audience, `iat` the issue time. `exp` falls within the issuer's maximum lifetime after `iat`, 1 hour by default.

```json
{
  "iss": "https://idp.example.com",
  "sub": "workload:prod:claude-integration-backend",
  "aud": "https://auth.claude.com",
  "iat": 1791230000,
  "exp": 1791230300
}
```